Tobias runs a small plant genetics group, and his inbox used to fill with attachments: every time a student finished a result in the Claude Science desktop app, they downloaded the files and sent them along. He would like a less cluttered way to see what people have produced.

Downloading files and sending them was how results were shared in the old desktop app, which has now closed. In Claude Science in Claude, a person shares a result by sharing a link to it. Tobias's students can send him that link instead of a pile of files. If the group is on a Team or Enterprise plan, there is a second option as well: on those plans, members can also share analyses with teammates.